**`session.jwt_secret`**

`jwt_secret` is the required field of the `session` block in the Claude apps gateway's `gateway.yaml`, the block that shapes the bearer tokens the gateway mints after sign-in. The secret signs those HS256 tokens and needs at least 32 bytes of entropy. It can be a single string or, for rotation, an array in which index 0 signs and all entries verify. Reference it through `${VAR}` or `${file:/path}` instead of writing it into the file. One way to generate a value:

```bash
openssl rand -base64 32
```